**`bundleDependencies`, `hasShrinkwrap`, and install scripts**

`bundleDependencies` or `hasShrinkwrap` in a package's lockfile entry means it bundles other packages or ships its own lockfile. The Claude plugin directory's npm lockfile form, for Verified organizations, allows no such package; pin a version without them or ship the code. Packages with an install script are also excluded, except these stable versions or later, with their optional packages in the lockfile: `core-js` 2.6.12, `core-js-pure` 3.26.0, `esbuild` 0.18.20, `fsevents` 2.3.2, `protobufjs` 7.2.5, and `sharp` 0.33.5.